`--env KEY=value` is a `claude mcp add` option that passes an environment variable to an MCP (Model Context Protocol) server in Claude Code. The `env` field of a server's entry in `.mcp.json`, the project-scope configuration file, does the same job. Use either one when a server connects but offers no tools. To check, run `/mcp` in a session and select the server. An empty tool list means the server started without registering any tools, usually because a required variable such as an API key is missing. The server's documentation lists the variables it needs.